**Extraction job: I force a particular tool call so the output is predictable, and I want Claude to reason carefully first. Do those combine?**

They conflict. On the Claude Messages API, a request with a forced tool call either skips thinking or returns an error. Thinking is the reasoning Claude does before it answers, so in the first case your extraction runs without the careful work you wanted, and in the second the request fails.

A prefill, where your request supplies the opening of Claude's reply, has the same conflict and the same two outcomes, so switching to one doesn't solve this.

Decide which matters more for the job. If you need the reasoning, leave the forced tool call and the prefill out of that request.